**Prompt content in Claude Cowork telemetry**

Claude Cowork includes prompt content in its OpenTelemetry (OTel) output by default. Claude Code works differently: there, prompt content is opt-in. Because of this default, Anthropic's CISO guide to agentic AI, written by Deputy CISO Jason Clinton, advises that if an organization's retention or privacy review has an opinion about prompt content in its SIEM (the system where security events are investigated), that question should be settled before the Claude Cowork stream is turned on.